The court-monitoring agent has run and produced its files, but no lawyer has seen them, and a legal operations director wants to know why nothing arrived. The `docket-watcher` managed-agent template in Anthropic's anthropics/claude-for-legal repository leaves delivery to the deploying team, and wiring it is one of the adaptation steps needed before production use. The README describes three routes for the director to decide on. The firm's docketing system ingests `./out/deadlines.yaml`, the structured deadline feed. The narrative report goes to Slack, email or the matter management workspace. Critical flags route to "whoever you want woken up." His task is to pick the destination for the report, connect the docketing system to the YAML file, and name the people who receive critical flags. A licensed attorney still verifies each computed deadline before it is calendared.